**Choosing a subagent or a dynamic workflow in Claude Code**

A subagent is Claude Code's quick, focused worker, suited to researching a question, verifying a claim, or reviewing a file. A dynamic workflow, a script Claude writes to run many subagents in the background, is for a job that outgrows a handful of subagents or whose findings should be cross-checked before you see them. Examples are a codebase-wide audit, a large migration, and a plan drafted from several angles. To start one, ask for a workflow in your prompt.